A platform engineer maintains a homemade AI bot for his company and wonders whether to retire it, keep it or split the work. Firecrawl faced that choice with its own Claude-powered bot. In late June 2026, it began moving work from the bot to Claude Tag, Anthropic's agent for team channels, one workflow at a time. Claude Tag reads a whole Slack thread and posts its work back into it, where the team can see and steer it, and Firecrawl's bot couldn't do that. Firecrawl also doesn't have to maintain the sandboxes that Claude Tag runs in. The bot was not shut off entirely: Firecrawl kept it only for jobs wired into its support system, according to Anthropic's case study.